**The variable doesn't contain my token: is the credential broken?**

An agent that prints its credential variable in a self-hosted Claude Managed Agents sandbox won't see the secret, and that is intended. The sandbox keeps a stand-in value, while the egress gateway inserts the actual token into the header of a request bound for one of the credential's listed hosts. Running `printenv GITHUB_TOKEN` for an environment variable credential called `GITHUB_TOKEN` shows the stand-in, recognizable by its prefix, `cma_ph_`.